Claude's built-in browser, the browser inside the Claude desktop app, has a default state that depends on the plan. On Team plans it is on by default. On Enterprise plans it is on by default unless the organization has turned it off. In organizations that have enabled HIPAA, the built-in browser stays off until an owner turns it on in **Organization settings > Capabilities**.